Sofia marked her weekly inventory prompt as a timed job in a TypeScript Agent SDK app, yet the marking has no effect on one machine, and her custom reason `Weekly-Run-2` vanishes everywhere.

Scheduled-run declarations (TypeScript Agent SDK v0.3.280 or later) consist of a message origin with `kind: "task-notification"` and `subkind: "scheduled-trigger"`, and Claude Code honors them only under certain conditions. It ignores the declaration in a process started without `CLAUDE_CODE_HOST_SCHEDULED_RUN`, which should be set to `1` in `env`. It also ignores the declaration when the process environment carries `CLAUDECODE` or `CLAUDE_CODE_CHILD_SESSION`, so she should check that machine for either variable.

The lost reason is a format problem. Claude Code keeps `fireReason` only when the value is 1 to 32 lowercase letters or underscores, which rules out capitals, hyphens and digits. This origin passes:

```typescript
origin: { kind: "task-notification", subkind: "scheduled-trigger", fireReason: "weekly_run" }
```